A contracts administrator wants an on-screen view of a vendor agreement review. The original output has many columns, one of them full of long comments, and she worries that the important fields will be pushed off the edge of her laptop display.

The dashboard template in Anthropic's claude-for-legal repository handles this in its rules for the table. The table is sortable, filterable and color-coded by severity or status. Its columns are the ones that were in the original output, trimmed to what fits on a screen.

Her long comments have an assigned position. The template says to put a "details" or "notes" column last, because "it's the one that gets truncated." With the comments at the far end, truncation falls on them, and she can sort or filter on the other columns.